A buyer works through a supplier's bid in a session where nothing can be written to disk. She worries that the details will be gone when she picks the job up next week.

Claude for Manufacturing's shared reply rules cover this case for records, which are handoffs to another skill or a store, such as a supplier bid record. Normally a skill saves the full record, names the file and shows only a short table of the fields a person decides on. If the record cannot be saved because there is no write access this session, the skill is told to print it in full, as a table and not a code block, and to mark it "not stored — paste this back next time". The buyer keeps that table and pastes it into her next session.